Weights and parameters are what change when Claude is retrained on a curated set of legal documents and corrected summaries. The purpose of adjusting them is a closer fit to one legal domain's specific requirements, along with summaries that follow the developer's own standards. A team focused on lease agreements, for instance, would retrain on its corrected lease summaries. That retraining is the step called performing fine-tuning, and only Amazon Bedrock currently supports it.